**How much a strip-and-retry removes**

A strip-and-retry, the resend that follows a 400 from the Claude API's preserved-thinking check on models such as Claude Fable 5.2 or Claude Haiku 5.5, has two sizes. Normally it removes thinking from the rejected block onward, a trailing run. When the history holds `role: "system"` messages or two same-role messages in a row, it removes every thinking block. In both cases the harness persists the fact of the strip, so later requests carry the stripped history and never the refused blocks.